# Decision guide: Claude Console or Admin API for checking EFS storage

Enterprise Frontier Safeguards (EFS) is in beta and is offered under your agreement with Anthropic, for example the Internal use only terms, the Commercial Terms of Service, and the Service Specific Terms. Once a workspace uses customer-owned storage with EFS, you need a way to follow the bucket's state.

**Choose the Claude Console for a quick look.** It shows statuses for Amazon S3 and Google Cloud Storage buckets. Go to the Data retention page (https://platform.claude.com/data-controls/retention), select **Organization** at the top, and read **Storage destinations**.

**Choose the Admin API for a scripted inventory of Amazon S3 buckets.** `GET /v1/organizations/external_storage` returns them newest first in pages of 20, or up to 1,000 with `?limit=`. Send `next_page` from one response as `?page=` in the next request to continue.

The two views use different vocabulary:

| Console label | Meaning | Admin API (Amazon S3) |
| --- | --- | --- |
| **Needs setup** | **Test setup** hasn't passed | `pending_configuration` |
| **Ready** | Passed **Test setup**, used by no workspace | `available` |
| **Active** | A workspace is set to use it | `active` |
| **Draining** | Used before, used by none now | `draining` |
| **Failed last check** | Most recent check didn't pass | `available` or `active`, with `healthy` as `false` |

The first four API values belong to `status.type`. **Failed last check** has no type of its own and comes from the `healthy` field.

If your script reads `healthy` and `last_checked_at`, know when they are updated. Activation sets them, and so does passing Anthropic's check before the bucket is attached as `safeguards_storage`. On Claude Platform, a daily check that reaches a result also sets them.